**Q: I'm writing a parser for the Claude API call that re-enables a key. Does it return an empty body on success, or a full object?**

It returns a full object. The Enable API Key endpoint (`POST /v1/organizations/api_keys/{api_key_id}/enable`, beta organization API) responds with a `BetaAPIKey` object that describes the key. The documented 200 response contains these fields:

- `id`
- `created_at`
- `created_by`
- `expires_at`
- `key_type`
- `name`
- `partial_key_hint`
- `principal`
- `scope`
- `status`, with the value `"active"`
- `type`, with the value `"api_key"`

In the example response, `created_by`, `principal` and `scope` are nested objects, and the timestamps look like `2024-10-30T23:58:27.427722Z`. The `"active"` status reflects that the disabled key has been turned back on.